`TF_VAR_organization_id` is the environment variable that supplies your organization ID to a configuration for the Anthropic Terraform provider (beta) that declares `variable "organization_id" { type = string }`. Export it before the Terraform commands, replacing the zeros with your own ID:

```bash
export TF_VAR_organization_id="00000000-0000-0000-0000-000000000000"

terraform init
terraform plan
terraform apply
```

The ID appears on the Organization settings page in the Claude Console, and `ant auth status` prints it as well.